**Stopping a `subscriptions/listen` subscription**

A `subscriptions/listen` subscription, the long-lived notification channel that SEP-2575 defined for the Model Context Protocol (MCP), is stopped by the client in a way that depends on the transport. On HTTP, closing the SSE (Server-Sent Events) response stream ends it. On STDIO, the client sends `notifications/cancelled` referencing the listen request's ID, and the server MUST then stop sending notifications for that subscription. SEP-2575 was created 2025-06-18 and has Final status. It stands as a historical record, while the current MCP specification sets the binding rules.